To keep conversation history tidy, a property-search agent drops everything except text and tool calls before sending an assistant turn back. Its builder chose `thinking: {"type": "between_tools"}` on Claude Sonnet 5.5, which skips up-front thinking, and assumed no `thinking` blocks would matter.

They still arrive. Between tool calls, Claude Sonnet 5.5 writes notes, for instance about which listings it just found. With `between_tools`, a note that runs longer than a sentence or two comes back as a `thinking` block, and each block carries a summary of the note.

The builder should remove the filter and pass these `thinking` blocks back unchanged, along with the rest of the assistant turn. The visible summary is not all that a block conveys: a block sent back gives the model the full note it wrote, not the summary. The agent should neither edit nor discard them.